A smart-home control agent on Claude Sonnet 5.5 condenses old turns as chats grow. Its developer sets the thinking type to `"between_tools"`, adds `block_binding` so that reasoning invalidated by those edits is discarded, and gets a 400.

On Claude Sonnet 5.5, `"between_tools"` takes the place of `"disabled"`, and it does not accept `block_binding`. Sending both is a 400 on the Claude API. In this mode there is no `drop_block`, the behavior that drops a `thinking` block whose preceding conversation was edited.

The developer removes `block_binding` and picks one of two approaches: keep the history append-only, or strip the `thinking` blocks from the edited turn onward before sending. To check the result, the preserved-thinking beta header can be sent alone. On a request that gets no error, blocks that failed the prefix check are still listed as `thinking_mismatch_allowed`.